Spotter by ThoughtSpot, listed in the Claude marketplace as the ThoughtSpot Spotter plugin, is meant for business and data teams, according to its listing. The listing gives its range as running "from everyday data questions to high-level strategic analyses." It also claims that Spotter helps those teams get answers and insights that they can trust, validate and act on, with the stated result of enabling everyone to use data to drive the business forward.